**Q: My tracing backend shows a service called "claude-platform" that I never configured. Where does it come from, and how do I name my own service?**

That label belongs to the Claude API's server-side OpenTelemetry spans. They are emitted inside Anthropic and delivered to the destination (your backend's OTLP endpoint) registered in the Console. They exist for the Claude API only.

The spans that the anthropic Python SDK emits inside your process are labeled by the `service.name` resource attribute on your `TracerProvider`:

```python
from opentelemetry.sdk.resources import Resource
from opentelemetry.sdk.trace import TracerProvider

provider = TracerProvider(resource=Resource.create({"service.name": "otel-cookbook"}))
```

With this provider, your SDK spans appear under "otel-cookbook" and the API's spans under "claude-platform". Both kinds of span are in beta, so names and attributes can change between versions.